To begin modernizing a system that has no work recorded for it, the Code Modernization plugin needs to learn what the person wants and run preflight, its opening stage. One command line does both, where `$system` names the system and the `--source` value is the location of its code:

```
/code-modernization:modernize $system --source <path to the code>
```

This is the answer `modernize-status` gives whenever it finds that nothing exists yet for the system it was asked about.